A news digest service splits a long reading job across threads, using a subagent entry that points back to the session's own agent. The developer searches for a place to give that entry its site restrictions and considers a script to keep two sets of settings in step.

No such script is needed on Claude Managed Agents (beta, header `managed-agents-2026-04-01`). In a multiagent session, the `predefined_agents` list of `subagents` can hold this entry:

```json
{"type": "self"}
```

A `self` entry carries no web settings of its own. It follows the current `web_search` and `web_fetch` settings of the session's agent, meaning the agent that the session runs. The developer sets `allowed_domains` or `blocked_domains` on that agent's web tool entries, and the `self` entry goes by them. Because it tracks the current settings, a later change to the idle session's tools reaches those threads from their next turn.